Two values, plainToken and encryptedToken, must come back from a Zoom Team Chat chatbot's webhook endpoint when Zoom checks a newly saved Bot Endpoint URL. A reply in the wrong format causes that check to fail. The Team Chat webhook guide in the Zoom plugin, found in the anthropics/knowledge-work-plugins repository, records this issue as "URL validation fails", names "Response format incorrect" as the cause, and gives "Return plainToken + encryptedToken" as the solution.